For an explosion in a Slack GIF, many particles must fly outward, respond to gravity and gradually disappear. Random angles and velocities send them in different directions, `x += vx` and `y += vy` move each particle, `vy += gravity_constant` supplies gravity, and lowering alpha (opacity) over time fades them away. The slack-gif-creator skill in Anthropic's anthropics/skills repository describes these steps under the name explode/particle burst.